**Q: Once I look up an OpenTelemetry destination with Anthropic's Terraform provider, which fields can I reference elsewhere in my config?**

The `anthropic_telemetry_destination` data source returns ten read-only attributes: `created_at`, `delivery_health`, `display_name`, `endpoint_url`, `header_names`, `id`, `state`, `traces`, `updated_at` and `workspaces`. `display_name` is the human-readable name, and it is null when none was set, so allow for that wherever you use it. `traces` holds the destination's settings for the traces it receives. `workspaces` says which of the organization's workspaces the destination covers. `delivery_health`, `state`, `traces` and `workspaces` are nested attributes with their own schemas. The provider, `anthropics/anthropic`, is in public beta.